**`cost_type` and `token_type` groupings**

`group_by[]=cost_type` on the Claude API's beta endpoint `GET /v1/organizations/analytics/cost` returns one row per cost component: tokens, web search, code execution, and `session_usage`, which is Claude Managed Agents session time. `group_by[]=token_type` returns one row per token type, and each of those rows has `cost_type: "tokens"`. Requesting both gives the per-token-type rows together with the web-search, code-execution and session-usage rows. Neither dimension counts toward `limit`, the number of rows per page.

```
GET /v1/organizations/analytics/cost?starting_at=2026-03-01T00:00:00Z&group_by[]=cost_type&group_by[]=token_type
```